**We have an agent prototype and want it in production. Is Claude Managed Agents meant for that?**

Yes, that is how Anthropic presents it to startups. On the page for Claude Startups, its program for early-stage founders, Anthropic says Claude Managed Agents lets you create your own production agents, and it names three capabilities: MCP, code execution, and tool use. On timing, Anthropic's wording is "Go from prototype to deployed agents in days." That estimate is the company's own claim. Claude Managed Agents is one of three products Anthropic lists for startups, alongside the Claude API and Claude Code.